**Q: Doesn't low effort just make Claude dumber? I've been afraid to touch it.**

Lowering the effort setting on a frontier Claude model does not take away its core capabilities. Its advanced judgment, reasoning ability and pattern recognition remain in place.

What gets cut is time spent on certain activities, such as planning, exploring options more thoroughly, re-reading and verifying its work. In Claude Chat or Cowork, you get the same model taking a faster, more direct route to the answer. That reduction can still matter on some tasks. If instructions get missed or long work ends before it's finished, the level is too low and you should raise it.